The Text Editor Tool lets Claude finish a coding request of several steps automatically. Take the prompt "write a function to calculate pi to the 5th digit in main.py, then create a test.py file to test it." Using version `text_editor_20250728` on Claude 4 and later models, Claude reads the existing file, adds the new function, creates the test file and writes comprehensive tests. Each step goes out as a text editor command that the developer's code executes.